A bug report's severity is either one of a few fixed labels or null when nobody has assigned it. In a Claude API structured outputs schema for Claude Sonnet 5.6 or Claude Opus 5.6, a field with `enum`, `const` or `allOf` allows null through `anyOf` with `{"type": "null"}`. A free-text field without those keywords uses `"type": ["string", "null"]`. Both forms stand in for `nullable`, the OpenAPI keyword that causes a 400 on these models.

```json
{
  "anyOf": [
    {"type": "string", "enum": ["minor", "major", "critical"]},
    {"type": "null"}
  ]
}
```